`pyvar-market-risk` is the skill included in the Pyvar Market Risk plugin, which appears in the Claude marketplace on claude.com. The listing shows it under "What's included" and labels it a Skill. According to that description, the skill runs pyvar's 71 market-risk functions, and it runs them on the live pyvar.com API.